Sofia, a QA engineer, runs an MCP server that drives a browser for end-to-end tests. She read that the move away from sessions concerns shopping carts and assumed her server was unaffected.

SEP-2567, the Model Context Protocol proposal created on 2026-03-11, uses the cart only as its canonical example of application state: a sequence of `add_item()`, `add_item()`, `checkout()` with a cart that exists implicitly per session. The category covers any stateful workflow, and the proposal names a Playwright browser instance, a database transaction and an open file descriptor. Sofia's browser is application state in exactly this sense. Under SEP-2567 her server would return an explicit ID for the browser instance from a tool, and the model would pass that ID into the later calls that act on it.